**Pausing Claude Code hooks without deleting them**

You can stop hooks from running in Claude Code for a while and keep every definition intact, but only as a whole. A single hook can't be switched off while it stays in the configuration. Hooks that come from managed policy settings also keep running if the pause is set at the user, project, or local level. Within those bounds, the way to suspend hooks is to put `"disableAllHooks": true` in your settings file.